How many messages were sent in a project, how many different people used it, and how many separate conversations it held are all answered per row by Get Chat Project Usage. That beta Claude API endpoint requires a Claude Enterprise plan and an API key with the `read:analytics` scope. The conversation figure can come back as null, which happens on aggregated rows for which a distinct count cannot be computed, so client code has to handle a null there. Messages are reported in `message_count`, people in `distinct_user_count`, and conversations in `distinct_conversation_count`.